Shoppers configuring a custom mechanical keyboard get asked, mid-paragraph, whether they prefer linear, tactile or clicky switches. Many skim past the question. The shop's developer, whose agent runs on the Claude API, would rather show a pop-up with three buttons, but the question arrives as ordinary text.

Rendering is one reason to promote an action to a dedicated tool, since some actions benefit from custom UI. Claude Code does this with question-asking: it is a tool, so the question can render as a modal and present options. The keyboard shop can follow the same pattern by defining a question tool whose typed arguments hold the question and the choices. When Claude calls it, the harness, which is the code that handles tool calls, has structured data from which to draw the pop-up and its three buttons.